To get reconciliation gaps to update after plugging, TRES Finance has to sync the latest on-chain balances. The cue is the user signalling that they are finished adding plugs, with words such as "done", "that's all" or "looks good". At that point the tres-recon-gaps skill of the TRES Finance plugin instructs Claude to start a data collect with `triggerDataCollect`, which returns `success` and `message`, or with an equivalent mutation found through `get_schema_summary` introspection.